Claude Desktop, Anthropic's desktop app for macOS and Windows, is where computer use runs, and getting its latest version is the first step toward using that capability in Claude Cowork or Claude Code. You download or update it at claude.com/download. Computer use, which lets Claude click, type and navigate your apps, is in beta for Pro, Max, and Ultra plans.